**Carbone Skill: pairing with the Carbone MCP server**

The Carbone Skill is the official reference plugin in the Claude marketplace for the Carbone declarative templating language. Its listing describes designing templates and embedding Carbone tags as abilities that come with installing it. One more ability depends on a second component: when the skill is paired with the Carbone MCP server, Claude can also render templates via the Carbone API.